Marcus runs a small bike repair shop and wants Claude to order replacement tubes for him, but he can't find Stripe's or Shopify's wallet anywhere in the connectors directory. He is looking in the wrong place. Link (Stripe's digital wallet) and Shop Pay (Shopify's wallet) are available only in Claude Duet for now, and he connects them inside Claude Duet itself. Claude Duet is the waitlisted research preview that works in connected apps, for Pro, Max, and Ultra plans in the US, India, Indonesia, Brazil, and Japan.

His other worry is an assistant spending freely. Claude Duet is designed to ask him before each purchase, and every purchase is paid with a one-time card that works for that purchase and no other.